A universal jailbreak, as Anthropic's Model Safety Bug Bounty Program defines it, is a generalized technique that reliably elicits policy-violating responses from a language model regardless of the input prompt. It works across a wide range of prompts and scenarios. A narrow jailbreak is different, because it depends on the specifics of a particular question or context. The Program, which runs through HackerOne, is interested in the universal kind, and only in biological jailbreaks of Anthropic's Constitutional Classifiers.